SEP-2575, the stateless proposal for the Model Context Protocol (MCP) created on 2025-06-18 (status Final), uses vPrev for the protocol version prior to the SEP and vPost for a version after it. One of its example scenarios pairs a client that supports only vPrev with a server that supports both vPrev and vPost:

1. The client sends initialization.
2. The server supports vPrev, so it returns initialization per the spec.
3. Client and server communicate per vPrev.